**Where should my morning briefings and evening wraps be saved in Claude Cowork so the evening one knows what I planned?**

Create a folder called Daily and point Claude Cowork at it as the working folder. In the "Daily bookends" workflow, every morning briefing and evening wrap gets written there in a file named by date in the form `YYYY-MM-DD.md`:

```
Daily/
  2026-04-28.md
  2026-04-27.md
  priorities.md
```

Because both runs use this folder, the evening run can read what the morning run set out to do. The accumulated dated files also let Monday's briefing look back over the previous week.